It is the last day of a spring promotion, and Tomás, who runs operations for a bicycle accessories shop, has chores rather than questions. A discount must end, some orders need fulfilling, and an Amazon price has to change. He wonders whether a tool that reports his numbers can also act on them.

The Windsor.ai for E-commerce plugin in the Claude marketplace does both, according to its listing. Besides reporting, the listing says it can update Shopify products and inventory, fulfill orders, create and end discounts, manage collections and tags, update Amazon listings and prices, and update WooCommerce. Each of Tomás's chores appears there: ending a discount, fulfilling orders and updating an Amazon price. He can therefore ask for those changes from Claude, with the work going through Windsor.ai.